# Worked example: from a new agent to a first message

This example sets up a code reviewer in Claude Managed Agents. A TypeScript setup script creates the reusable agent, and a Python job starts sessions against it.

**Step 1: create the agent (TypeScript SDK).**

```ts
const agent = await client.beta.agents.create({
  name: "Code Reviewer",
  model: "claude-opus-5-6",
  system: "You are a helpful coding agent.",
  description: "Reviews modules on request.",
  metadata: { team: "backend" },
  tools: [{ type: "agent_toolset_20260401" }],
});
```

Only `name` (1-256 characters) and `model` are mandatory. The model appears here as a plain ID string; the alternative is an object with `id`, `speed`, `effort` and `inference_geo`. The other text is optional and bounded: 100K characters for the `system` prompt, 2048 for `description`, and 16 `metadata` pairs whose keys reach at most 64 characters and values at most 512.

**Step 2: start a session with its task (Python SDK).** `AGENT_ID` is the `agent.id` from step 1, and `ENVIRONMENT_ID` identifies an existing environment, the template for the container where tools execute. The `initial_events` array carries the first message, so one call both creates the session and assigns the work.

```python
session = client.beta.sessions.create(
    agent=AGENT_ID,
    environment_id=ENVIRONMENT_ID,
    initial_events=[
        {"type": "user.message", "content": [{"type": "text", "text": "Review the auth module."}]},
    ],
)
```

**Step 3: fetch the message's ID if it is needed.** The `session` object does not repeat the seeded event. Listing the session's events returns it with the ID the server assigned:

```python
events = client.beta.sessions.events.list(session.id)
```